Anthropic's legal team, which uses Claude Cowork, pointed Claude at its full legal intake backlog of 742 Jira tickets and asked what the work actually looked like. The analysis reshaped how the team structures intake. It addressed which categories can be templated, which need a human from the start, and where the queue was backing up and why.